**Some of our customers don't qualify for zero data retention. How do we keep their Claude requests on Google Cloud out of it?**

On Claude Models on Google Cloud (Google managed), put those requests in a new project. This applies to any traffic that shouldn't get zero data retention (ZDR), such as ineligible end customers using the models that your Platform Zero Data Retention terms cover. Configure the project to meet the 30-day data retention requirement of the models it uses. Then ask your Anthropic account team to keep ZDR off that project. Order matters here: leave the project unlinked in the Verification Portal until the account team confirms, because ZDR can cover any project linked to your company.